RFC 9207 defines authorization server issuer identification, and Claude Platform OAuth (beta) implements it through the `iss` parameter. `auth.claude.com` includes `iss` on every redirect to your app. Error redirects carry it too: they arrive at your redirect URI with the query parameters `error`, `error_description`, `state`, and `iss`.